**Can Terraform write the resource block for something I'm importing?**

*First time importing with the Anthropic provider. I don't know all the arguments the resource block should have.*

Terraform can generate it. Write only an `import` block, with the address you want and the object's import ID (these are example values):

```hcl
import {
  to = anthropic_workspace.research
  id = "wrkspc_01AbCdEf23GhIj"
}
```

Then generate the configuration:

```bash
terraform plan -generate-config-out=generated.tf
```

The output is incomplete in three ways. Secrets and skill files can't be imported, and URLs are left `null` because they're sensitive. Add those values in `generated.tf`, run `terraform plan` to check the result, and run `terraform apply` to finish the import.